An eleventh-grade U.S. history teacher complains that his students summarize documents well but never argue from them or admit what cuts against their view. He is preparing a lesson on whether Reconstruction succeeded or failed. The grades 9–12 guidance in Anthropic's `k12-lesson-plan-creation` skill, in its social studies reference file in anthropics/k12-teacher-skills, aims at that kind of argument. Analysis questions should push toward argument construction and the acknowledgment of counterevidence. Background knowledge comes through complex texts, with students expected to take notes and synthesize. The readings are challenging primary and secondary sources, which students source, contextualize and corroborate independently. Discipline-specific and college-level vocabulary is assumed or quickly reviewed. A plan written to this guidance would spend little class time defining terms and would ask his students to address evidence that complicates their claim.